**I want to poll the `healthy` flag on our External Storage and page on-call when it flips to false. Good plan?**

Don't build monitoring on it. In the Claude API's External Storage beta (`anthropic-beta: efs-2026-10-01`), `status.healthy` is a boolean that tells you whether the bucket passed its latest recorded check. It can stay `true` after the bucket has stopped working, so an alert waiting for `false` could remain silent during a real failure.

The companion field `status.last_checked_at` gives the time that latest recorded check ran, in RFC 3339 format, which tells you how old the `healthy` result is.

Both fields appear on the `available`, `active` and `draining` statuses. The `pending_configuration` status, for storage that isn't verified yet, has neither one.